"Why can't I turn this on?" asks a junior developer at a company that sells warehouse robotics software. He was told to enable automated review of the team's agents, but the server was installed some time ago and his account has no administrator rights.

He is looking for risk detection in self-hosted Claude Managed Agents, and two prerequisites concern him. The server must run a self-hosted Claude Managed Agents release that includes risk detection; if it doesn't, the fix is to upgrade the server. The person who turns the feature on also needs the `admin` role in the console on that server.

His next steps are to have the server's release checked and upgraded if needed, and to get the `admin` role or hand the task to a colleague who holds it. A third requirement is that the server's inference credential can call `claude-haiku-5-5`.